A held wait call is a call to the `wait` tool that the application has left unanswered until a slow tool's result is ready. It matters when ending an async tool call early on the Claude Messages API. If the last response in `messages` contains a `tool_use` block with no result, such as a held wait call, the application answers it in the same message as the `failed` result. For a wait call, the recommended answer is `A result arrived.`